**Decision guide: middleware on the client or on one request?**

Anthropic SDK middleware, also called an interceptor, runs your code before the HTTP client sends a request and again once that client has the response. It fits cross-cutting work: logs, custom retry logic, annotations on requests, and a fallback model for declined requests. The remaining choice is where to attach it.

**Attach it to the client when every request needs it.** Supply all the middleware at client creation. Python uses `middleware=[first, second]`, and TypeScript and Ruby use `middleware: [first, second]`. The C# form is `Handlers = [first, second]`, and the Go form is `option.WithMiddleware(first, second)`. PHP takes `'middleware' => [$first, $second]`. Java chains `.addInterceptor(first).addInterceptor(second)`, and Rust chains `.middleware(first).middleware(second)`.

**Attach it to one request when the rest of the traffic should be unaffected.** In the Python SDK, with `logging_middleware` and `timing_middleware` as your own functions:

```python
client = Anthropic(middleware=[logging_middleware])

message = client.with_middleware(timing_middleware).messages.create(
    model="claude-opus-5-6",
    max_tokens=1024,
    messages=[{"role": "user", "content": "Hello, Claude"}],
)
```

Later calls made directly on `client` run only `logging_middleware`. Three details govern this Python method:

- The return value is a copy of the client, with the client's own middleware ahead of whatever you added.
- Several additions go in as individual arguments, as in `with_middleware(first, second)`.
- Don't close the copy, because it shares its HTTP client with `client`.